A leatherworker has several pictures of a new satchel on Etsy: a front view, a close-up of the stitching and one of the bag being worn. He cannot decide which should come first, and none of them has a written description yet.

A skill named `main-photo-and-alt-text` addresses both gaps. It is one of five skills in the Bulk Photo & Video Upload for Etsy plugin from the Claude marketplace. The skill chooses the main photo of an Etsy listing and writes alt text, meaning image descriptions, for the listing's photos. It is meant for when a seller asks which photo should be first, wants to change the main image, or needs alt text or image descriptions. The leatherworker's two requests, a lead picture for the satchel and descriptions for its photos, both fall within this skill.